The seo-ai-visibility audit checklist in Anthropic's Small Business plugin includes word count among its per-page checks but sets no target number for it. A page passes when it has enough words to answer the question. The checklist explains the absence of a target with the phrase "thin is a symptom, not the disease," where thin refers to a page with little content.